**Lead time rule (supplier-quote-request skill)**

The bid-comparability reference in the Claude for Manufacturing plugin's supplier-quote-request skill sets two conditions on how a bid states lead time. First, it is split into first article and production. Second, it is counted from a named event, such as receipt of order or receipt of tooling approval. A bare figure like "8 weeks" meets neither condition and is the form that the reference tells buyers not to accept.